# Questions about encrypted fields in Claude Messages API (beta) tool results

**Which tool results can contain encrypted data?**
In beta Messages API responses (`POST /v1/messages`), an `advisor_redacted_result` block has `encrypted_content`, an `encrypted_code_execution_result` block has `encrypted_stdout`, and every `web_search_result` block has an `encrypted_content` string beside `url`, `title` and the nullable `page_age`.

**Where does a redacted advisor result appear?**
It sits in the `content` field of an `advisor_tool_result` block, next to that block's `tool_use_id`. The redacted form pairs `encrypted_content` with a `stop_reason`. The same field could instead hold an `advisor_result`, which has readable `text` and a `stop_reason`, or an `advisor_tool_result_error`, which has an `error_code`.

**Can my application decode, trim or reformat the advisor's `encrypted_content`?**
No. The value contains the advisor's output as an opaque blob. Pass it back exactly as received, without inspecting or modifying it.

**Why did code execution return encrypted standard output?**
The Python code that Claude ran with the code execution tool called the web search tool. In that case the API substitutes `encrypted_code_execution_result` for the usual `code_execution_result`.

**What else does that block contain?**
It keeps `stderr`, `return_code` and a `content` array of `code_execution_output` blocks with `file_id` values. The field that changes is `stdout`, which becomes `encrypted_stdout`. The values below are placeholders.

```json
{
  "type": "encrypted_code_execution_result",
  "content": [{"type": "code_execution_output", "file_id": "<file id>"}],
  "encrypted_stdout": "<encrypted string>",
  "return_code": 0,
  "stderr": ""
}
```